Cycle times pulled from the CAD system look suspiciously short to a cell supervisor, whose parts need many tool swaps and a finishing cut. She wants to know if either was counted.

According to the quote-build skill in Anthropic's Claude for Manufacturing plugin, Fusion's `getMachiningTime` ignores the tool-change time it is given. The skill's CAM path therefore reads machining time per operation and adds tool changes itself (rule 7.2), using the plant's value from the Plant context block:

```
tool-change time = Tool change min × the op's tool-change count
```

Finishing is handled openly too. Times that cover roughing alone are labelled rough-only (rule 7.6). A finish pass the CAM setup does not cut is added by the feature path, the skill's calculation from speeds and feeds, and labelled as such.